A spending cap on a session from a Claude Managed Agents deployment is measured at list price, even for an organization that has negotiated a discount. For that reason the cap triggers at or before the actual charge. In the Anthropic Terraform provider, this ceiling on a session's list cost is the optional `max_list_cost`, placed inside `limit`, which is required within the `budget` attribute of `anthropic_beta_deployment`. The example caps a session at $5, since the amount counts cents.

```terraform
limit = {
  max_list_cost = {
    amount   = "500"
    currency = "USD"
  }
}
```